The `anthropic-java-*` platform artifacts extend the Anthropic Java SDK for use with a cloud platform. There are five: `anthropic-java-vertex`, `anthropic-java-bedrock`, `anthropic-java-foundry`, `anthropic-java-aws` and `anthropic-java-google-cloud`, the last of which is in beta. Each is an addition to the base `anthropic-java` dependency, so the base stays in the build. The version must be the same on both. With the base declared as below, the platform artifact is also set to 3.24.0.

```groovy
implementation("com.anthropic:anthropic-java:3.24.0")
```